The Messages API is the one interface through which the browser and computer use SDK toolsets run. The toolsets are classes in Anthropic's Python and TypeScript SDKs that connect Claude to a browser or desktop that the developer supplies through a driver. Each platform that offers them does so through the Messages API, and the status is beta everywhere. Managed Agents has no support for them, so an agent built on Managed Agents cannot use either toolset.